A message arrives unprompted on a messaging app, by email or over social media, offering shares in Anthropic. The sender describes the access as "exclusive" or "limited-time," pushes the recipient to invest quickly, and asks to be paid in cryptocurrency, by wire transfer or through another hard-to-trace method. Each of these behaviors is one that Anthropic lists as a reason to be especially cautious of a potential Anthropic stock scam.